# How to Take a Contract from Review to Renewal with commercial-legal

These steps use the commercial-legal plugin from Anthropic's Claude for Legal. Its outputs are drafts for attorney review, not legal conclusions.

1. **Review the agreement.** Run `/commercial-legal:review` on a vendor agreement, an NDA or a SaaS subscription. Three skills sit behind this command: vendor-agreement-review, nda-review and saas-msa-review.

2. **Escalate what needs a decision.** Use `/commercial-legal:escalation-flagger` to route a contract issue and draft the ask.

3. **Brief the business.** The stakeholder-summary skill turns a review into a summary for business stakeholders. It has no slash command of its own.

4. **Reconstruct what changed.** For a contract that has been amended, `/commercial-legal:amendment-history` traces the changes across the base agreement and its amendments.

5. **Check approaching renewals.** Run `/commercial-legal:renewal-tracker` to see contracts whose cancel-by deadlines fall within 90 days.

6. **Rely on the scheduled agents between sessions.** The plugin has three. The renewal-watcher agent sweeps the renewal register every week. The deal-debrief agent, also weekly, surfaces signed agreements that contain deviations. The playbook-monitor agent proposes updates to the team's playbook when a clause has drifted.

7. **Decide on playbook changes.** Run `/commercial-legal:review-proposals` to review and approve the playbook update proposals that are pending.